After a merger, two engineering departments share one GitHub repository, and each department's administrators set up Claude for it separately. Now Claude won't start on pull requests there and complains about being enabled twice.

PR Steward, the Claude Code feature that watches pull requests, reports this with a comment saying `this repository has PR Steward enabled in more than one Claude workspace`. The people who can resolve it are the Owners or Claude Ship admins of the Claude organizations involved.

They need to agree on a single Claude organization to hold the repository. They keep the repository in that organization and remove it from the others. A developer who sees the comment should pass it to those Owners or admins.